**Q: Is Anthropic's privacy thinking just the generic kind any software company has, or does it account for AI?**

It accounts for AI explicitly. Anthropic states that it assesses worldwide privacy laws and regulations, along with its customers' needs, in the unique context of artificial intelligence and large language models. That setting frames the assessment: the laws and the customer needs are both considered as they apply to AI and to large language models specifically.

This is part of what Anthropic calls a holistic approach to data privacy and security, the description it gives when asked about GDPR or related issues.